Someone with work running in several repos needs a way to find each session, resume it and switch among them as results come in. Filtering by status, project or environment narrows the list of sessions, and grouping by project organizes it. All of this happens in a single place that holds every active and recent session: the sidebar that Anthropic added to the Claude Code desktop app in its April 2026 redesign.